The commented `volumes:` block under the `cma-server` service in `docker-compose.yml` is part of giving a Docker Compose self-hosted Claude Managed Agents server its agent identity signing key, the key that signs tokens naming each agent. First, if the archive has a `compose` directory, run `mv agent-identity compose/agent-identity`. Next, delete the service's `volumes: *server_mounts` line and uncomment the block below it. Copy any edits you made to `x-server-mounts` into the block, since `cma-server` no longer reads that list. Last, in the directory holding `agent-identity`, run this, except on Docker Desktop for macOS or rootless Docker:

```bash
sudo chown -R root:root agent-identity
```